Kwame maintains an internal tool that turns plain requests into regex patterns, JSON and Python snippets. He tried to score everything with one script. It catches broken syntax, but it passes a well-formed regex that matches phone numbers when the request was for email addresses.

Claude Academy's course on Claude with Google Cloud's Vertex AI splits the criteria for a code generation prompt between two grader types. Format (only Python, JSON or regex, without explanation) and Valid Syntax (the code has valid syntax) work well with code graders, which evaluate outputs programmatically. Task Following (the response directly addresses the user's task with accurate code) is better suited to a model grader, which uses another AI model, because of its flexibility. Kwame keeps his script for format and syntax and adds a model grader for the phone-versus-email kind of mistake.